# Decision guide: which credential for SSH remote sessions in Claude Desktop on 3P?

In an SSH remote session, Claude Desktop on third-party (3P) 1.40609.0 or later runs Claude Code on a remote host. Two questions settle the choice of inference credential.

**1. Does it expire?** A passed credential stays in use for the life of the Claude Code process on the host, including after Claude Desktop closes, and the same account or root can get it. Prefer single sign-on or a credential helper that issues short-lived tokens over a long-lived key. Signing in on the host with AWS or Google doesn't remove the exposure: those credentials are kept on the host, are used while Claude Desktop is closed, and are open to the same accounts.

**2. Does it work remotely?** A credential helper does, with every supported provider. For providers other than Google's, the alternatives are:

| Provider | Besides a credential helper |
| - | - |
| LLM gateway | Static API key, single sign-on |
| Claude API | Static API key, Sign in with Claude Console |
| Microsoft Foundry | API key, in-app Entra ID sign-in |
| Amazon Bedrock Mantle | Bearer token |
| Amazon Bedrock | Bearer token, identity provider sign-in |
| Claude Platform on AWS | API key |

Amazon Bedrock and Claude Platform on AWS also accept AWS sign-in (IAM Identity Center) or a named AWS profile, provided the host runs Linux or macOS and has a sign-in of its own. Before Claude Desktop 20.12914.0, only an Amazon Bedrock named profile works this way. Both providers refuse:

- AWS sign-in or a named profile on a Windows host
- a named profile whose `inferenceBedrockAwsDir` isn't below the user's home directory
- a named profile with no `inferenceBedrockProfile` where the folder is `~/.aws`

A refused kind fails the session at start, unless a launcher starts Claude Code.